**Full tool list for the Actively plugin in Claude?**

The Actively plugin, which connects Claude to Actively AI's per-account agents, lists 13 tools in the Claude marketplace:

- `generate_smart_fields`
- `get_agent_decisions`
- `get_agent_decisions_sections`
- `get_agent_memory`
- `get_agent_memory_sections`
- `get_bulk_agent_decisions`
- `get_bulk_agent_memory`
- `get_recent_account_activity`
- `get_smart_field_schemas`
- `get_workflow_instructions`
- `list_workflows`
- `lookup_accounts`
- `search_agent_memory`

Going by their names, four of the tools concern agent memory and three concern agent decisions. Two refer to smart fields, two to workflows and two to accounts. Nine of the 13 names begin with `get_`, and the other four begin with `generate_`, `list_`, `lookup_` and `search_`.